**In the PayPal plugin for Claude, aren't /sandbox and /test-accounts basically two names for the same thing?**

They are separate commands with different output, although both concern the PayPal sandbox. The `/sandbox` command shows PayPal sandbox setup, credentials and developer dashboard resources. The `/test-accounts` command shows PayPal sandbox test accounts along with scenario-specific testing tips.

A developer looking for sandbox setup details or credentials would run `/sandbox`, and one who wants test accounts or advice for testing a particular scenario would run `/test-accounts`. Both belong to the five slash commands of the PayPal plugin in the Claude plugin marketplace.